**Q: Does Anthropic send my app a notification when a customer disconnects it? I was planning to flip their account state when that arrives.**

No such notice arrives, so don't build on one. With Linked billing in the Claude Platform OAuth beta, a customer can unlink your app whenever they like from their Linked platforms page at platform.claude.com/keys/linked-platforms, and Anthropic doesn't tell you that it happened. Finding out is your product's job. You check whether the customer is still linked, and you decide when to do it: after a refused request, before billing them, or on a schedule.